**How to add a vertical UI component to an agent built on anthropics/commerce-agents**

The `commerce-ui-tools` skill in the commerce-builder Claude Code plugin describes how to give a shopping or merchant agent a component specific to one vertical, such as travel or telecom. In this design a component is a tool that the model calls, and the host renders the result.

**1. Build a `PresentationExtension`.** The type lives in `commerce_common/presentation.py` (the package directory is `commerce-common/commerce_common/`). Supply these parts:

- the tool description and the `input_schema`, which are what the model sees;
- the `payload_model`, which validates the same shape as the `input_schema`;
- the `component` name, the string that the host renders;
- the enrich hook, the server-side step that joins facts from records tools returned this session.

**2. Choose a name that no built-in uses.** `build_tools` rejects an extension whose name collides with a built-in presentation component.

**3. Hand the extension to the agent.** The method depends on the runtime path:

- With `ShoppingAgent` or `MerchantAgent`, pass it as `extra_presentation_tools`. The file `examples/travel/api/main.py` shows this.
- On the Agent SDK and MCP paths, either subclass the toolset or pass `executor_class=`, so that the executor receives it as `extensions`.

**4. Account for prompt caching.** The extension's bytes join the cached tool list. The `commerce-prompt-caching` skill covers that subject.

To get the skill, install the plugin:

```bash
claude plugin marketplace add anthropics/commerce-agents     # or the path of a local clone
claude plugin install commerce-builder@claude-commerce-agents
```